EUDR compliance, a Claude marketplace plugin that checks farm plots for forest loss after the EU Deforestation Regulation cut-off, includes plot and farm tools with effects beyond reading. Its listing states that these tools send plot geometry to emem.dev for measurement. The listing also says that setting a farm boundary replaces the old one, so the new boundary takes the place of the previous boundary.